**I stumbled on an Anthropic page called "System prompt" for Claude Haiku 5.5. What am I looking at? A starter template for developers?**

What you found is the system prompt that Claude Haiku 5.5 uses on claude.ai and in the Claude apps. Anthropic publishes that text, and those two surfaces are the setting it describes, so read it as a record of the instructions the model runs with there.

If your goal is to write good prompts for your own application on `claude-haiku-5-5`, the resource meant for that is "Prompting Claude Haiku 5.5", which explains the behavioral differences and prompting patterns specific to this model.